**The `anthropic-workspace-id` header with the OpenAI SDK**

The `anthropic-workspace-id` header is an extra requirement for certain keys used with the Claude API's OpenAI SDK compatibility layer, the feature that lets official OpenAI SDKs call Claude models. It applies when the Developer API key is a personal key or a service account key scoped to the organization. With such a key, every request has to carry the header. One way to cover all calls is to configure it as a default header on the OpenAI SDK client.